**Recognizing a client tool request in a Claude API response**

An application can tell that Claude wants a client tool run by checking why the response stopped: the `stop_reason` reads `tool_use`. The content array then carries at least one block of type `tool_use`, possibly next to text. From each block, read `name` for the tool, `input` for arguments shaped by the tool's `input_schema`, and `id` for the unique value that links the eventual result to the call.

```json
{
  "id": "msg_01Aq9w938a90dw8q",
  "model": "claude-opus-5-6",
  "stop_reason": "tool_use",
  "role": "assistant",
  "content": [
    { "type": "text", "text": "I'll check the current weather in San Francisco for you." },
    {
      "type": "tool_use",
      "id": "toolu_01A09q90qw90lq917835lq9",
      "name": "get_weather",
      "input": { "location": "San Francisco, CA", "unit": "celsius" }
    }
  ]
}
```